An integration that needs to inspect or modify the settings of a Zoom Rooms location adds `/settings` to that location's path in the Zoom Rooms API. The update uses `PATCH`, and both requests are relative to `https://api.zoom.us/v2`:

```
GET   /rooms/locations/{locationId}/settings
PATCH /rooms/locations/{locationId}/settings
```

The `rooms.md` inventory in the Zoom plugin for Claude identifies the read as `getZRLocationSettings` and the update as `updateZRLocationSettings`.